**Identity and scope: two properties of a Claude Platform Developer API key**

Two questions describe most of how a Developer API key, the secret used to call Claude, behaves: whom does it act as, and where does it work?

*Identity* comes from the **Linked account** setting when the key is created in the Claude Console. Linking yourself yields a personal key, which acts as you with your roles and suits a tool that only you run. Linking a service account yields a service account key, which acts as that account and suits shared or unattended workloads. **Not linked** yields a workspace key, a legacy type that acts as no one.

Identity also sets an end point. A personal key stops working when its owner leaves or is removed from the organization, which is why a shared job shouldn't depend on one. A service account key is unaffected by one person's departure and stops when the service account is archived. Neither type outlives its owner. A workspace key has no owner to follow: it works in the workspace it was created in and stops when that workspace is archived. New integrations should use personal or service account keys.

*Scope* is a choice for personal and service account keys, with two options:

| Scope | Where the key works | Consequence |
| --- | --- | --- |
| One workspace | Only that workspace | Also stops if the owner loses access to the workspace or the workspace is archived |
| Organization | Workspaces where the owner's role allows API use | Each Claude API request names a workspace |

The two properties combine. A personal key scoped to one workspace, for instance, can be ended by its owner leaving the organization, by the owner losing access to that workspace, or by the workspace being archived.